A regional sales manager at a packaging firm spends her day switching between a chat with Claude, where she thinks through accounts, and her CRM, where the records live. She wants to know whether she can handle the CRM work from the Claude side.

If her CRM is HubSpot, the HubSpot Sales plugin is built for this. It is listed in the Claude plugin marketplace at claude.com/marketplace/plugins/hubspot-sales, and its listing opens with the line "Run your HubSpot sales workflow directly from Claude."

The plugin works by adding skills to Claude, and those skills cover the full sales day. They range from importing contacts and deals and getting a morning brief to preparing for calls, drafting follow-ups, logging calls and reviewing the pipeline. The listing page at that address is where she can read what the plugin offers.